**Q: A colleague told me the forecast assumptions in the initiating-coverage skill have to be spelled out for every product and every region. True?**

Your colleague is right. Task 5 (Report Assembly) of the initiating-coverage skill, in Anthropic's anthropics/financial-services repository, marks Projection Assumptions as critical and says it "separates amateur from professional analysis". The write-up must go product-by-product, with 8-12 points per product, and region-by-region, with 6-8 points per region. It must also include assumptions for margins, opex (operating expenses), capex (capital expenditure) and working capital. The length set for Projection Assumptions is 2,000-3,000 words.